Marcus is an analyst at a company on Claude's Team plan. He has the address of a remote Model Context Protocol (MCP) server for a forecasting tool and wants to add it himself, but he is a regular member.

On Team and Enterprise plans, custom connectors are added at the organization level. An Owner adds the connector for the organization, and each member then connects with their own account. Enterprise plans have one extra route: a member whose custom role includes managing the organization's libraries can add it too. A member without one of those roles can't add a custom connector. Marcus is on Team and isn't an Owner, so he should send the server URL to an Owner and ask them to add it, then connect once it appears.